**Will the harness check notice edits to my grader file?**

*It's separate from the runner script in my `/claude-api hillclimb` setup.*

Only if the file is listed in `_state.json.harness_paths`. The eval scaffold's harness-integrity gate is a change detector built on a hash that the runner computes. That hash takes in the runner itself, any lockfile that sits beside the runner or in the directory you run it from, and the files named in `harness_paths`. An unlisted file such as your grader is invisible to it, as are `node_modules/` and the interpreter and SDK versions. When the hash differs from the one last recorded with `--approve-harness`, the runner exits with code 2.